"Keep it to a single sheet," a research director tells her team, tired of long documents landing the night before companies report. She wants to know what Claude's version would contain. The `earnings-preview` skill in Anthropic's anthropics/financial-services repository defines its output as a one-page earnings preview with six parts:

- Company, quarter and earnings date
- A consensus estimates table
- Key metrics to watch, ranked by importance
- A bull/base/bear scenario table
- A catalyst checklist of the things that will determine the stock's reaction
- A trading setup covering recent stock performance and the implied move from options

This page is the fifth and last step of the skill's workflow. Under the repository's terms, it is draft analyst work product: every output is staged for human sign-off, and the user is responsible for verifying it.